# How to set up web access for Claude Science on a Pro, Max, or Ultra plan

Claude Science is a set of plugins that you turn on in Claude, and some of those plugins look things up on public websites. These steps apply to Pro, Max, and Ultra plans. On Team and Enterprise plans, an Owner controls the web access settings.

**1. Bring over earlier work.** The standalone Claude Science desktop app has closed. If you used it, add your work to Claude at claude.ai/move-claude-science.

**2. See what a plugin uses.** Open the plugin in **Plugins** or **Customize**, whichever one your sidebar shows. There you can see the websites it uses and the terms for its databases and software.

**3. Turn on two settings.** Go to **Settings > Capabilities**. Claude usually needs both of these on to reach the sites:

- **Allow plugin-listed web requests**
- **Use the internet while making files**, which some accounts label **Allow network egress**

**4. Allow sites that plugin updates add.** A site that arrives with an update waits until it is allowed. On claude.ai or in the Claude desktop app, go to claude.ai/science or **Settings > Capabilities**. Select **Review** on the notice about new resources, then select **Allow sites**, which may read **Allow site**. This allows every new site in the list.

Members of Team and Enterprise plans leave step 4 to an Owner, who follows the same **Review** and **Allow sites** sequence from **Organization settings > Claude Science** or **Organization settings > Capabilities**.